Beta is the current release status of `anthropics/anthropic`, the official Terraform provider from Anthropic. The practical meaning of that label is that breaking changes should be expected, so a configuration written for one release may need edits for a later one. The provider's version is set in the root module's `required_providers` entry, with a constraint such as `version = "~> 0.3.0"`, where the number is replaced by the newest minor version on the Terraform Registry.